A low rank for email or chat on a given question is no reason to leave it out of a search, since the ranking exists to weight results. Separate rankings apply to decision questions, status questions, document questions, people questions and factual or policy questions, because each benefits from certain connected tools being searched first. These per-type priority orders are defined in source-management, a skill in Anthropic's Enterprise Search plugin.